**`WorktreeCreate` and `WorktreeRemove` hook events**

`WorktreeCreate` and `WorktreeRemove` are Claude Code hook events that were added in version 2.1.50 on February 20, 2026. They relate to agent worktree isolation, in which an agent runs in a worktree of its own. The events enable custom version control system (VCS) setup and teardown when that isolation creates or removes worktrees.